Finding leads, enriching data and writing highly personalized sales messages are tasks that customers of the sales outreach platform Clay hand to an AI model of their choosing. Only weeks after Claude became available on Clay, one of the models those customers chose most readily for this work was Claude 3 Haiku, according to the case study that Anthropic published about Clay.